Claude can still search the web in Cowork (local mode) after a Claude Enterprise organization applies the HIPAA configuration, provided search was on before, because Cowork takes its lead from the organization's web search setting and the configuration doesn't alter it. Disabling search for everyone, across chat and Cowork alike, is an Owner's job: open **Organization settings > Capabilities**, find **Data sources**, and switch off **Web search**. For Cowork and the Code tab on managed computers only, the Claude Desktop policy key `disabledBuiltinTools` is the alternative.